**Which environment variable do I actually need to set for Zoom webhooks?**

Set `ZOOM_WEBHOOK_SECRET`. The webhooks skill of the Zoom plugin, a partner-built Claude plugin in the anthropics/knowledge-work-plugins repository, lists it as the required `.env` variable for Zoom webhooks. Its purpose is HMAC signature verification of webhook payloads, which means your code uses this secret when it checks the signature on a payload that arrives at your endpoint. The skill's table of standard `.env` keys has two other entries, but neither is marked as required: `WEBHOOK_SECRET_TOKEN` is an alias for the same secret, and `ZOOM_VERIFICATION_TOKEN` is for legacy use only.